# Configuring `ZoomMtg.init()` in the Zoom Meeting SDK Web Client View

Client View is the full-page form of the Zoom Meeting SDK for Web, driven by a global object named `ZoomMtg`. The partner-built Zoom plugin for Claude, in the `anthropics/knowledge-work-plugins` repository, documents it in the skill `zoom-meeting-sdk-web-client-view`. The method `ZoomMtg.init()` accepts an options object, and its defaults determine what a meeting offers when an option is left out.

**Features that start on.** Seven boolean toggles default to `true`. `isSupportAV` enables audio and video, `isSupportChat` enables in-meeting chat, and `isSupportQA` enables webinar Q&A. `isSupportCC` covers closed captions, `isSupportPolling` covers polling, `isSupportBreakout` covers breakout rooms, and `isSupportNonverbal` covers nonverbal feedback.

**Toggles that start at `false`.** There are three: `isSupportSimulive`, `disableVoIP` and `disableReport`. The first enables Simulive when set to `true`. The other two are negative switches, so `true` disables VoIP or the report feature.

**Advanced booleans.** Four default to `false`: `debug` for debug logging, `patchJsMedia` for applying media fixes automatically, `disableCORP` for disabling web isolation, and `leaveOnPageUnload` for automatic cleanup when the page closes. The fifth, `isShowJoiningErrorDialog`, defaults to `true` and shows an error dialog when a join fails.

**Advanced values.** The remaining advanced options take strings, an array or an object:

| Option | Purpose | Default |
|---|---|---|
| `helper` | Path to helper.html | `''` |
| `externalLinkPage` | Page for external links | none listed |
| `webEndpoint` | For ZFG environments | none listed |
| `meetingInfo` | Array of strings naming the meeting info to display | `[...]` |
| `inviteUrlFormat` | Custom invite URL format | `''` |
| `loginWindow` | Login popup size | `{width: 400, height: 380}` |